**Q: In auto permission mode, I assumed that if the safety check is unreachable, the tool call gets passed to my permission callback. Mine are just refused. Bug?**

Refusal is the default behavior. In auto permission mode, when the CLI cannot reach the safety check, it refuses the tool calls that need that check. Version 0.2.194 of the Claude Agent SDK for Python added `ask_when_auto_mode_cannot_check` to change this, and the option is off by default. Once you turn it on, those calls go to your `can_use_tool` permission callback instead of being refused. They arrive with `context.auto_mode_unchecked` set to `True`, which tells your callback that the check did not happen, so it can hand the decision to a person.